**When output is blocked by content filtering**

A commercial customer of Anthropic may see an error reporting that a content filtering policy blocked the output. For an explanation of the cause, the place to look is the Commercial Customers collection of the Anthropic Privacy Center (privacy.claude.com), which serves API, Console, Team and Enterprise customers. The exact wording of the error is "Output blocked by content filtering policy", and the article's title quotes it: "Why am I receiving an 'Output blocked by content filtering policy' error?"